A sales manager complains that Claude Desktop restarted while she was typing. Her administrator, Kwame, had entered 72 for the update deadline, assuming it simply matched the default.

The managed-configuration key involved is `autoUpdaterEnforcementHours` ("Auto-update enforcement window", integer 1–72, since version 1.2581.0). It sets the hours before a downloaded update force-installs, and it applies only when auto-updates are enabled.

Unset and 72 behave differently. Unset, the app restarts after 72 hours once the device has been idle for 10 minutes, and on macOS it also waits up to 72 hours while the keychain is locked. With any number, even 72, the app restarts when time is up even if the user is active. To get the idle wait back, Kwame leaves the key blank. Both modes wait while Claude is mid-task on the device or the update server doesn't answer.